A trademark-only practice has no use for questions about patent filing strategy, and a patent-only practice has no brand watch list to supply. To avoid asking such things, the interviewer needs to know the user's IP subject areas early. That is why, in Anthropic's claude-for-legal repository, the ip-legal plugin's cold-start-interview skill places its practice-mix question immediately after the question about the user's role, ahead of everything else. Specialists then finish in a 3-minute interview, and only generalists go through the whole thing.